**Worked example: a competition-law watchlist**

Suppose a regulatory counsel using the regulatory-legal plugin from Anthropic's claude-for-legal repository wants the reg-feed-watcher skill to follow antitrust developments. The skill's source catalog, with URLs verified as of May 2026, offers the following pieces.

She starts with the FTC. The main feed at `https://www.ftc.gov/feeds/press-release.xml` is open RSS covering enforcement, rules, blog posts and settlements. Because her interest is competition, she picks the topic sub-feed `press-release-competition.xml` and skips `press-release-consumer-protection.xml`. The FTC's blog feed at `ftc.gov/feeds/business-blog.xml` is available separately.

The Justice Department gives her two routes. The main feed at `https://www.justice.gov/news/rss` carries every DOJ press release across divisions, with the Civil, Antitrust and Civil Rights Divisions all feeding in, so she would have to filter it client-side by topic. The Antitrust Division page at `https://www.justice.gov/atr/news-feeds` instead lists several Atom/RSS feeds by content type, covering press releases, speeches and statements of interest. She chooses the division feeds.

When a rulemaking matters to her, she turns to the Regulations.gov JSON API at `https://api.regulations.gov/v4/documents`. After registering for a free key at open.gsa.gov/api/regulationsgov/, she can follow the docket, its public comments and its supporting documents, which is the use the catalog recommends.

Later a law firm alert summarizes an enforcement action. The catalog classes law firms, commentators and aggregators that summarize primary material as Secondary, while the regulator itself is Primary. It says always to trace a secondary item back to the primary before treating it as authoritative, so she locates the agency's own release first.